`BetaManagedAgentsAgentToolset20260401Params` configures the Managed Agents agent toolset in the Claude PHP SDK, and it can share an agent's `tools` array with an MCP toolset. Its `defaultConfig` below sets the auto permission policy, under which a call can pause for approval. Its `configs` switch off web fetch and web search. All of the classes shown are in the beta namespace `Anthropic\Beta\Agents`.

```php
use Anthropic\Beta\Agents\BetaManagedAgentsAgentToolset20260401Params;
use Anthropic\Beta\Agents\BetaManagedAgentsAgentToolsetDefaultConfigParams;
use Anthropic\Beta\Agents\BetaManagedAgentsAutoPolicy;
use Anthropic\Beta\Agents\BetaManagedAgentsMCPToolsetParams;
use Anthropic\Beta\Agents\BetaManagedAgentsWebFetchToolConfigParams;
use Anthropic\Beta\Agents\BetaManagedAgentsWebSearchToolConfigParams;

$tools = [
    BetaManagedAgentsAgentToolset20260401Params::with(
        defaultConfig: BetaManagedAgentsAgentToolsetDefaultConfigParams::with(
            permissionPolicy: BetaManagedAgentsAutoPolicy::with(),
        ),
        configs: [
            BetaManagedAgentsWebFetchToolConfigParams::with(enabled: false),
            BetaManagedAgentsWebSearchToolConfigParams::with(enabled: false),
        ],
    ),
    BetaManagedAgentsMCPToolsetParams::with(mcpServerName: 'github'),
];
```